**Hook events in the Claude Agent SDK (Python)**

Hooks are Python callbacks that the Claude Agent SDK fires automatically on fixed lifecycle events. The events include `UserPromptSubmit`, `PreToolUse`, `PostToolUse` and `Stop`, and this list is not exhaustive. `UserPromptSubmit`, for example, fires every time a user message is about to be sent to the model. The Agent SDK workshop's guided demo attaches a hook to an event by using the event name as a key in the dictionary for the `hooks` option:

```python
hooks = {"UserPromptSubmit": [memory_hook]}
```